Optibot Code Review is a plugin listed in the Claude marketplace. It brings AI-powered code review directly into Claude Code. According to its listing, the plugin catches three kinds of problems before they ship: production-breaking bugs, business logic issues and security vulnerabilities. To do so, it analyzes local changes, compares branches and reviews patch files.